The stopping rule for prompt rounds in an eval-driven cost-reduction search for a Claude app counts consecutive misses. A prompt round tests an edited prompt variant against the incumbent, meaning the best configuration so far. A variant misses when it fails to beat the incumbent by more than the noise band, the range of differences that the eval's own measurement noise can produce. Once two variants miss in a row, prompt editing stops.